Priya leads a team that just got a "migrate" verdict on moving its billing service to a new language. Before Step 1 begins, she wonders whether the team needs to build a separate harness to prove the port behaves like the original.

The Claude Code Migration Kit (GitHub repository anthropics/code-migration-kit-with-claude-code) handles this with `prompts/00b-judge-setup.md`, titled "00b — Judge setup." It runs after the feasibility gate signs off "migrate" and before Step 1, but only if the feasibility report's call #3 found too few tests on the public surface to judge parity. The prompt calls that the common case.

Priya should check call #3. If her suite already exercises the public surface, or is already written in a third language, she has her judge. She skips the prompt and carries that suite into Step 6.